**Q: We take appointments through Wix Bookings and also sell products through Wix Stores. I'd love to offer products to people who book, but I worry about messaging someone who cancelled, or messaging anyone twice. Can a Claude plugin help plan that?**

The WiX Stores Sales & CRO - Automations.app plugin in the Claude marketplace has a skill for this, `wix-stores-bookings-cross-sell`. According to the listing, it designs an opt-in cross-sell for a business that uses both Wix Stores and Wix Bookings. The skill maps real order and booking events, and it addresses both of your worries by excluding cancelled bookings and duplicate sends.